**Adding directions to /init**

`/init` is the Claude Code command that scans a codebase and summarizes its structure, dependencies, commands and coding patterns in a `CLAUDE.md` file. You don't have to run it bare. When you run `/init`, you can add special directions that tell Claude which areas you want it to focus on, so you have a say in where its attention goes during the scan.